**Q: NodeLocal DNSCache is enabled on our GKE cluster. Does the sandboxes chart for self-hosted Claude Managed Agents need to be told, and what about our other cluster that uses Cloud DNS?**

Yes, both setups need one extra line in `cma-values.yaml` before you install the `cma-sandboxes` chart.

For NodeLocal DNSCache, first print the upstream address:

```bash
kubectl -n kube-system get svc kube-dns-upstream -o jsonpath='{.spec.clusterIP}'
```

Put that output in place of `<address>`:

```yaml
gke: {dns: nodeLocalCache, kubeDnsUpstreamIP: <address>}
```

For Cloud DNS for GKE, the line takes no address:

```yaml
gke: {dns: cloudDns}
```

GKE Autopilot clusters use Cloud DNS for GKE, so an Autopilot install takes the `cloudDns` line. Either line is an addition to the file, and `platform: gke` stays in place alongside it.